The deviation log is section 7 of the Claude Code Migration Kit's `RULEBOOK.md` template. Every departure from the documented process gets one line in it, whether a skipped pass, a waived check or an untriggered default. A line holds a `DEV-001`-style ID, a date, what was skipped or waived, and who sanctioned it. The template supplies this table with a sample row:

```
| ID | Date | Deviation | Sanctioned by |
|---|---|---|---|
| DEV-001 | [date] | [e.g., Step 3 per-file review pass skipped — budget] | [who] |
```